A connector tool that a Claude Enterprise custom role sets to "Always allow" can still ask for approval in two products. For members using Claude Code, prompt-free calls need permission from the role's connector permissions and from Managed Settings policies together, with the more restrictive one winning. For members using Claude Cowork, tools that can write face an extra approval gate and are approved per task until the organization turns on Allow "Always allow" for connector tools.